Two pieces of news shared one Anthropic article on October 28, 2026: a technology intelligence platform had become available inside Claude, and the company behind it had adopted Claude throughout its own business. The platform was IDC Quanta, which IDC customers could use in Claude from the day of publication. The company was IDC Research (IDC), which built the integration together with Anthropic and which the article credits with more than 60 years as a global leader in technology intelligence.